**Q: I've got the ID of one of our organization's roles. How do I look up just that role through the Claude API?**

Call the Get RBAC Role endpoint: send a `GET` request to `/v1/organizations/rbac_roles/{rbac_role_id}`, with your role's ID in place of `{rbac_role_id}`. The endpoint retrieves a single RBAC Role by its ID and returns it as an `RBACRole` object.

```bash
curl https://api.anthropic.com/v1/organizations/rbac_roles/$RBAC_ROLE_ID \
    -H 'anthropic-version: 2026-10-21' \
    -H "Authorization: Bearer $ANTHROPIC_API_KEY"
```

Check your organization type first. Get RBAC Role belongs to the RBAC Roles API, which only Claude Enterprise organizations can use. If your organization isn't a Claude Enterprise organization, this lookup isn't available to you.